A contractor reviewing a colleague's code for a collaborative browsing widget sees several calls on a session object. She wants to check them against the documented methods before approving the change.

The `zoom-cobrowse-sdk` skill in the partner-built Zoom plugin (anthropics/knowledge-work-plugins) lists six Zoom Cobrowse SDK methods under its API reference:

```
ZoomCobrowseSDK.init()
session.start()
session.join()
session.end()
session.on()
session.getSessionInfo()
```

Only `init()` is called on `ZoomCobrowseSDK` itself, and the other five are called on `session`. She can compare each call in the change with these six names, then open `references/api-reference.md`, which the skill describes as covering all SDK methods and interfaces. Initialization settings are documented separately in `references/settings-reference.md`, and event types are in `references/session-events.md`.